After two bus-scheduling companies merge, their developers inherit a Rust service that drafts rider notices with Claude. One half of the business buys Claude through Microsoft's cloud and the other through Amazon's. The plan on the whiteboard is a separate hand-built client for each.

One library covers both. From its public beta launch on December 16, 2026, Anthropic's Rust SDK worked with the Claude API and also with these cloud platforms:

- Microsoft Foundry
- Amazon Bedrock
- Claude Platform on AWS
- Claude Models on Google Cloud (Anthropic managed)
- Claude Models on Google Cloud (Google managed)

The team adds the crate with `cargo add anthropic` and uses it for the Microsoft and Amazon deployments alike. Since both halves then depend on the same crate, they share its caveat: until version 1.0, a minor release could include breaking changes.